Benchmarking season has arrived for a patent-drafting assistant. The team wants to compare several Opus and Sonnet versions on week-long drafting threads, and every candidate must be able to condense older turns automatically so the comparison stays fair.

The capability is threshold compaction, a beta Messages API feature that summarizes older context once input tokens reach a threshold. These Opus and Sonnet models support it:

- Opus: `claude-opus-4-6`, `claude-opus-4-7`, `claude-opus-4-8`, `claude-opus-5`, `claude-opus-5-5`, `claude-opus-5-6`
- Sonnet: `claude-sonnet-4-6`, `claude-sonnet-5`, `claude-sonnet-5-5`, `claude-sonnet-5-6`

Each test request carries the beta header `compact-2026-01-12` and a `{"type": "compact_20260112"}` entry in `context_management.edits`. One setting needs attention for `claude-opus-5-6`: Claude Opus 5.6 writes long summaries and `max_tokens` caps them, so it should be at least 16,000 there.